A department head is startled when a new report says one employee ran up $288.68 of Claude use in a week across 73 requests. The report's author had read this row from the Claude for Government Analytics API (beta):

```json
"cost": {
  "currency": "USD",
  "amount": "288.678000",
  "list_amount": "288.678000",
  "requests": 73
}
```

The figure is a hundred times too high, because `amount` is in US cents: `"288.678000"` is about $2.89. The value arrives as a string, so the report has to convert it to a number and divide by 100 to show dollars.

A row from the `/cost` path has this `cost` object in place of `usage`, with `currency`, `amount`, `list_amount`, and `requests`. `list_amount` equals `amount`. The amount is an estimate, not an invoice. It covers self-managed tiers, while usage on Anthropic-managed tiers adds `0`.